**Defining a schema for code execution results. What comes back when Claude opens a file, and when it writes one?**

Both operations go through `text_editor_code_execution`, one of the two sub-tools of Claude's code execution tool, and each has its own result type.

Viewing returns `text_editor_code_execution_view_result` with five fields: `file_type`, `content`, `num_lines`, `start_line` and `total_lines`.

```json
{
  "type": "text_editor_code_execution_view_result",
  "file_type": "text",
  "content": "{\n  \"setting\": \"value\",\n  \"debug\": true\n}",
  "num_lines": 4,
  "start_line": 1,
  "total_lines": 4
}
```

Creating returns `text_editor_code_execution_create_result`. Its field `is_file_update` reports whether the file already existed, so `false` means it was new.

```json
{
  "type": "text_editor_code_execution_create_result",
  "is_file_update": false
}
```

Either object appears as the `content` of a `text_editor_code_execution_tool_result` block.